Developers building their first version of a Model Context Protocol (MCP) client or server have to pick a way for JSON messages to pass between the two, which MCP calls a transport. At this early stage, the most common pick is the one built on standard input and output: the stdio transport.